**Enforcing a rule or guiding behavior in Claude Code**

When an organization configures Claude Code, each requirement raises one question: must it hold no matter what Claude chooses, or is it advice on how to work? A requirement of the first kind needs the client itself to apply it, independent of Claude's decisions, and that is the job of managed settings. Advice of the second kind influences Claude's behavior without guaranteeing an outcome. It goes into the managed CLAUDE.md, the organization-wide instruction file, which offers no hard enforcement.